Thinking that stops verifying after a summary can be traced through three checks. One is whether the current model is able to read the blocks at all. Another is whether any compaction since the thinking was written ran on a model without preserved thinking, because a single such request is enough to break it. The last is whether `system` or `tools` differs from the compaction request, not counting a `defer_loading: true` tool that has never been referenced. These are the verification conditions for turns kept after a `compaction` block in Claude API on-demand compaction (beta `compact-2026-09-04`).